When a production incident needs investigating, three kinds of data can be queried from within Claude Code: logs, metrics and traces. The queries run across whichever observability tools the user has connected. This way of examining incidents is a capability of AWS Agents for DevSecOps, the Claude marketplace plugin powered by AWS Ops Agent and AWS Security Agent.